To create, load, modify, secure or print PDF documents in .NET, DevExpress has a new API named `DevExpress.Docs.Pdf`, which the Claude marketplace listing characterizes as a modern object-oriented DOM approach. Within the DevExpress Office & PDF File API plugin, the skill that handles this API is `devexpress-office-file-api-pdf-new`, listed next to `devexpress-office-file-api-pdf`, the skill for the DevExpress PDF Document API.